**Which switch cases cover MCP activity in response.Content?**

*I have a type switch for custom tools in my Go Claude API client and figured MCP calls would land in the same `ToolUseBlock` case. Correct?*

The MCP connector (beta) has block types of its own. Calls appear as `anthropic.BetaMCPToolUseBlock` and results as `anthropic.BetaMCPToolResultBlock`, both in the `Content` of the response from `client.Beta.Messages.New`:

```go
for _, block := range response.Content {
    switch b := block.AsAny().(type) {
    case anthropic.BetaMCPToolUseBlock:
        fmt.Println("call:", b.ServerName, b.Name, b.Input)
    case anthropic.BetaMCPToolResultBlock:
        fmt.Println("result:", b.IsError, b.JSON.Content.Raw())
    }
}
```

On a call block, `ServerName` identifies the server, `Name` the tool and `Input` the arguments. On a result block, `IsError` flags a failed call, and `b.JSON.Content.Raw()` gives the result content as raw JSON.